**More events than the first response showed**

Checking on an agent from a terminal takes a plain curl request to `https://api.anthropic.com/v1/sessions/$SESSION_ID/events` in the Claude Managed Agents beta. Results come in pages, so a single response may not be the whole listing. To move on to the following page, repeat the GET with the same headers and append the query parameter `page`:

```bash
curl "https://api.anthropic.com/v1/sessions/$SESSION_ID/events?page=page_abc123" \
  -H "Content-Type: application/json" \
  -H "x-api-key: $ANTHROPIC_API_KEY" \
  -H "anthropic-version: 2026-10-21" \
  -H "anthropic-beta: managed-agents-2026-04-01"
```